**Four mistaken beliefs about Priority Tier on the Claude API**

Priority Tier is the service tier in which the Claude API serves a request ahead of all other requests. Service tiers are legacy, and several wrong assumptions about them are easy to make.

**"Any team can switch it on."** A Priority Tier commitment has to be in place first, and commitments are no longer for sale. Organizations that already hold one may keep using the tier through their contract end date.

**"Each request must ask for priority."** The reverse is true. With a commitment in place, Messages API requests use Priority Tier unless told otherwise, since `service_tier` defaults to `"auto"`. The deliberate step is opting out, which is done with `"standard_only"`. This Python SDK call is served from standard capacity alone:

```python
import anthropic

client = anthropic.Anthropic()

message = client.messages.create(
    model="claude-opus-4-8",
    max_tokens=1024,
    messages=[{"role": "user", "content": "Suggest names for a hiking newsletter."}],
    service_tier="standard_only",
)
```

**"My code has to reroute overflow."** No rerouting logic is needed. When traffic goes past the committed capacity, the API moves the extra requests to standard tier by itself. One limit remains: requests assigned Priority Tier count against the regular rate limits too, and a request that would exceed those limits is declined.

**"It covers every Claude Platform API."** The Messages API supports service tiers, on select models. Managed Agents does not support them, so work that runs there cannot use Priority Tier even when the organization has a commitment.